Before any phase ships under the code-modernization plugin, the rules that carry the system's core purpose, or that would be costly to get wrong, have to be proven equivalent. These P0 rules are taken from `BUSINESS_RULES.md` and serve as the regression suite; one rated below High confidence blocks its phase from starting until an SME (subject-matter expert) confirms it. A same-stack version uplift that lacks a rules file is held to its baseline instead: the new version must reproduce `analysis/$system/BASELINE.md` and the result files referenced there. The `modernize-brief` command writes all this into the brief as the Behavior Contract.